`approval_surface` and `require_host_approval` are two settings of the merchant agent in anthropics/commerce-agents that render into the static prompt and into refusals. Because they are part of that fixed text, they are set per deployment, and a change to either one is a redeploy. The value of `approval_surface` should name the real surface on which changes are approved.